**Drafting a final proof: three, two or three versions**

"Most elegant," "most elementary" and "shortest" are the three briefs given to Opus drafts, on the view that a strong model can really write a proof in distinct styles; a comparator then selects the best. Haiku also produces three drafts, for another reason: its raw output is considered rougher, so choosing the cleanest version counts for more. Sonnet produces two, and the comparator keeps the cleaner. These are the tier defaults for the presentation pass of math-olympiad, Anthropic's competition-math plugin for Claude Code.